# Walkthrough: The AI-Assisted Agent Generation Prompt in plugin-dev

The agent-development skill of the plugin-dev toolkit (`anthropics/claude-plugins-official`) includes a prompt pattern, extracted from Claude Code, for having a model draft a Claude Code plugin agent. It opens with the author's request:

```
Create an agent configuration based on this request: "[YOUR DESCRIPTION]"
```

Five requirements follow. The model is to extract the core intent and responsibilities, then design an expert persona for the domain. Third comes a comprehensive system prompt, with clear behavioral boundaries, specific methodologies, edge case handling, an output format and a "When to invoke" section giving 2-4 trigger scenarios as prose bullets. The last two requirements are an identifier and a description with triggering conditions.

The answer is requested as JSON:

```
{
  "identifier": "agent-name",
  "whenToUse": "Use this agent when... Typical triggers include [...]. See \"When to invoke\" in the agent body.",
  "systemPrompt": "You are..."
}
```

These three fields are then converted to the agent file format with frontmatter. The complete template is in `examples/agent-creation-prompt.md`.

The skill's general rules give two ways to check the output. An identifier must run 3-50 characters, use only lowercase letters, numbers and hyphens, and start and end with an alphanumeric character. By those rules `api-analyzer-v2`, `test-gen` and `code-reviewer` pass, while `my_agent` fails for its underscore, `-start` for its leading hyphen and `ag` for being too short. The system prompt should be in second person, as the "You are..." placeholder shows. The skill recommends "You are..." and "You will..." and advises against "I am..." and "I will...".